Late on a Friday, Samir's deployment job for his newsroom's Claude Plugin ends with HTTP 503. He assumes the upload was lost, reports it as a total failure, and wonders whether anything reached the server.

The error code tells him. When Create Plugin Version (`POST /v1/organizations/plugins/{plugin_id}/versions`) in the Claude Plugins API returns a 503 with `registration_pending` in `error.details.error_code`, the version was stored but is not yet usable. A later version create on the same Plugin completes it.

Samir changes his job to inspect the code instead of treating every 503 alike. On `registration_pending`, it logs the version as stored but unusable, and a later call to Create Plugin Version for the same `plugin_id` finishes the job. He can then read the Plugin back to see which version it serves. The Plugins API is limited to Claude Enterprise organizations.